# Troubleshooting: a Claude Code teammate never received a message

**Symptom.** In a Claude Code agent team, made up of a lead and its teammates, a message does not reach its recipient. The report depends on who sent it.

When an agent sent the message, the error is in that agent's tool result and is not shown as a banner in your terminal:

```text
Failed to write to researcher's inbox — nothing was sent. Try again, or message the lead.
```

When you sent it yourself, by typing `@name` followed by your message in the lead session, you get a notification, and Claude Code leaves your text in the prompt box:

```text
Couldn't write to @name's inbox — message not sent. Try again.
```

**Cause.** Claude Code delivers a message by writing to the teammate's mailbox file under `~/.claude/teams/{team-name}/inboxes/`. If it can't create or update that file, the recipient gets nothing. Possible reasons include a full disk, a directory that isn't writable, and another agent holding the inbox lock for too long.

**Fix.**

1. Send the message again, or ask the sending agent to. Contention for the inbox lock is temporary and clears on a retry.
2. Check how much disk space is free.
3. Confirm that your user can write to `~/.claude/teams` and to the files beneath it.

**Older versions.** Before v2.1.224, Claude Code reported a message as sent even when the write had failed, so on those versions a success report did not prove delivery.